Striking a word, inserting a phrase or restructuring a subclause shows a counterparty that the reviewer has specific asks, and such edits take less time to read, understand and accept. Swapping out an entire clause signals "we threw out your drafting": it comes across as aggressive, requires a full re-read, and throws away language that was acceptable. On that reasoning, and on the principle that a redline serves negotiation and is not a rewrite, the `dpa-review` skill in Anthropic's claude-for-legal privacy-legal plugin directs Claude to keep Data Processing Agreement edits as small as possible.